Multilingual support on Claude Platform is available on every model, with no restriction to one model or tier. The feature is Claude's ability to understand and produce text across many languages. Its supported models include `claude-fable-5-2`, `claude-mythos-5-2`, `claude-opus-5-6`, `claude-sonnet-5-6` and `claude-haiku-5-5`, along with versions such as `claude-sonnet-4-6` and `claude-haiku-4-5-20251001`. Universal availability does not mean identical results in each language: performance varies by language, so developers should test the languages that matter to their use case.